**Q: Rules for the question text and input names in an html-plan `doc-ask`?**

In html-plan's `doc-ask` block, the form that presents a decision to the reader, the first `<p>` is the question, and it is 15 words at most. Control names must be unique on the page, so a second decision needs a `name` different from every other control's.

```html
<doc-ask id="retry">
  <p>Should a failed send retry on its own?</p>
  <label><input type="radio" name="retry" value="3" checked> Yes, 3 times, 5 minutes apart</label>
  <label><input type="radio" name="retry" value="no"> No</label>
</doc-ask>
```

The question here is eight words long, and the name `retry` is now taken for the whole page.